**Postgres says the database is in use when I try the swap on Kubernetes**

*Everything in my self-hosted Claude Managed Agents cluster is scaled down, yet my rename failed. What's the correct SQL for swapping in the restored backup, and how do I get past this?*

Log in as a database administrator, connect to the `postgres` database, and run the two renames in this order, where `<database>` is the name in your connection string:

```sql
ALTER DATABASE <database> RENAME TO <database>_upgraded;
ALTER DATABASE <database>_restored RENAME TO <database>;
```

For the in-use failure, look at `pg_stat_activity` and close the connections it shows. A connection pooler is one example of what may still be attached. Afterward, run again each statement that failed.